While tidying a project he inherited, a freelance web developer finds a folder of saved Claude Code prompts under `.claude/commands/`. He wonders whether new ones belong there too, and whether the existing ones still load the same way as newer files.

The command-development skill in Anthropic's plugin-dev plugin answers both questions in a note at its top. The `.claude/commands/` directory is a legacy format. New skills should use the `.claude/skills/<name>/SKILL.md` directory format, where each skill has a named directory containing a `SKILL.md` file. Both formats are loaded identically, and the only difference between them is file layout.

So the inherited files load just as the newer layout does, and his new work goes under `.claude/skills/`. For details of the preferred format, the note points to the `skill-development` skill.